Ski-resort guests chat with a concierge whose greeting and instructions mention the time, and extra tools appear once lift-ticket checkout loads. Its developer, now on Claude Haiku 5.5, suspects such conveniences but cannot remember where they all live.

Claude Haiku 5.5 has preserved thinking on the Claude API. A `thinking` block stays valid only while the system prompt, tool set and prior messages match what produced it. The migration script's scan looks for three prompt-and-tool patterns: timestamps and environment reads inside prompt builders, an opening message rebuilt from state, and tool lists mutated after the session starts.

```text
python3 shared/preserved-thinking-migration/prefix_diff.py --scan path/to/repo
```

A hit proves nothing alone, since it is a regex lead. The developer should read each reported `file:line` and confirm it by diffing consecutive captured requests or by checking the API's response.